`BetaManagedAgentsAlwaysAllowPolicy` has no required property left for the caller to set in v13 of the Claude API C# SDK (API version `2026-10-21`), since its one-value enum was removed. A class in that position is created with an empty constructor:

```csharp
new BetaManagedAgentsAlwaysAllowPolicy();
```

Nearly all of the removed enums belonged to the `Type` property of a class under `Anthropic.Models.Beta`, in `Agents`, `DeploymentRuns`, `Deployments`, `Dreams`, `Environments`, `MemoryStores`, `Sessions`, `UserProfiles`, and `Vaults`.